**A per-question try/except in Messages API benchmark runs**

A try/except around each per-question call isolates failures in a benchmark run on the Messages API. With it, one `stop_reason="refusal"` or one unrecoverable error scores that question as zero and the run continues. In the Claude Cookbook's Python agentic search harness, `sample()` runs a single question and raises a `RuntimeError` on any stop reason other than `end_turn`, `pause_turn` or `max_tokens`, so it is the call to wrap. The cookbook's `grade_response()` helper supplies the F1 score:

```python
scores = []
for q in SAMPLE_QUESTIONS:
    try:
        r = sample(q["problem"])
    except Exception:
        scores.append(0.0)
        continue
    g = grade_response(client, GRADER_MODEL, q, r["text"])
    scores.append(g["f1"])
```